**Asking for the outcome instead of the procedure's name**

A technical editor named Tomás sends review requests to his team's agent, and he keeps a sticky note of exact procedure names because he assumes the agent needs them.

With repository skills in Claude Managed Agents (beta `managed-agents-2026-04-01`, Anthropic-hosted `anthropic_cloud` environments only), the note is unnecessary. A skill is a folder under `.claude/skills/` in a mounted GitHub repository, and its `SKILL.md` carries a description that the model matches against the intent of a request.

An agent on `claude-sonnet-5-5` with `anthropics/claude-cookbooks` mounted can receive this message:

```text
Do a notebook audit of managed_agents/CMA_iterate_fix_failing_tests.ipynb against the cookbook style guide, and give me the score.
```

The words "skill" and "cookbook-audit" never appear, yet the `cookbook-audit` skill is triggered, since its description reads "Audit an Anthropic Cookbook notebook based on a rubric. Use whenever a notebook review or audit is requested."